An assistant to the information security chief of a county government is asked to find a short session on how public agencies can use Claude against cyberattacks, and to block the time on the chief's calendar. The chief has less than an hour free that morning and wants to know whether anything fits.

Anthropic scheduled a webinar that matches: "Best Practices for Government: Cyber Defense and Incident Response with Claude." It was set for January 27, 2027, from 9:00 to 9:45 AM PT, so it takes 45 minutes. The assistant enters that title, that date and that Pacific Time slot on the calendar. For the invitation notes, the listed speakers, all from Anthropic, are Michael Caracciolo (Marketing, Public Sector), Omkhar Arasaratnam (Member of Technical Staff, Product Engineering) and Lizzie Alvarado Ford (Technical Staff, Public Sector).